A developer at a delivery company gets a complaint that a customer's phone never rang, yet the call's status reads completed. He cannot see what went wrong.

Michael Carpenter, Director of Product on Twilio's Programmable Voice team, described this trap in Anthropic's Q&A about his Claude Code project, the Feature Factory. A call that fails to connect can show completed status because the parent call completed even though the child call never answered.

Carpenter says production Twilio applications are challenging because the surface area is enormous, with dozens of products and thousands of parameters, and because failures are often silent. He gave two more examples. A misconfigured webhook throws no error; it simply doesn't fire. A recording callback with a relative URL generates an error that Twilio logs in the debugger, "where no one looks."